# Troubleshooting the Message Batches API

These entries cover surprises with requests sent through `POST /v1/messages/batches`, where each request carries its own Messages API parameters in `params`.

## One request is errored and its user profile differs from the header

The optional `anthropic-user-profile-id` header, meant for acting on behalf of a party other than your organization, applies to every request in the batch. An individual request whose `user_profile_id` body field conflicts with the header is errored. Make the body field agree with the header.

## A 400 error when `messages` ends with an `assistant` turn

Ending the conversation with a partial `assistant` message is called prefill:

```json
{"role": "assistant", "content": "The best answer is ("}
```

On a model that supports prefill, the response continues directly from that text. On a model that does not, creating such a message returns a 400 error. Remove the final partial `assistant` message or choose a model with prefill support.

## `usage.output_tokens` is larger than `max_tokens`

This can be expected behavior. The `max_tokens` limit applies to each call to the requested model. A request that uses server tools can call the model more than once, so its total output can pass the limit. Shorter output is also normal, since a model may stop before the maximum. The highest value that `max_tokens` accepts differs by model.

## The prompt cache missed for no obvious reason

Use the optional `diagnostics` parameter in `params` and supply `previous_message_id`, which identifies an earlier request to compare against. The response then includes `diagnostics.cache_miss_reason`, an explanation of any prompt-cache divergence from that prior request.